A university's platform team, on Claude Enterprise, is reorganizing its departments and has about 200 Plugin settings to write. Carlos wants to know how quickly his script may run, given that a teammate's cleanup job also changes Plugins that afternoon.

The Set Plugin Installation Setting endpoint of the Claude Plugins API (`POST /v1/organizations/plugins/{plugin_id}/installation_settings/{target}`) has a rate limit of 60 requests per minute per organization. That allowance is shared by all Plugins API requests that create, change or delete something, so the teammate's job draws on the same 60.

Carlos needs to spread his 200 writes over at least four minutes, and over more if both jobs run together. He should also send the writes for any one Plugin one at a time. The Plugins API is not offered to Claude Console organizations or to those with HIPAA readiness enabled.